At Hassan's bank, policy forbids administrators from consenting to a third-party app. He manages collaboration tools and has been asked to deploy Claude for Outlook, whose standard approval link grants consent on Anthropic's app.

The consent command of the claude-for-msft-365-install plugin gives an alternative for organizations with such a policy. First, Hassan registers the bank's own single-tenant Entra app with the same delegated Microsoft Graph permissions: Mail.ReadWrite, Calendars.Read, People.Read, User.Read and offline_access. Next, admin consent is granted on that app. Finally, he passes the app's client ID as `graph_client_id` when generating the Outlook manifest; the plugin's command for generating the add-in manifest XML is `/claude-for-msft-365-install:manifest`.

The data flow is the same as in the standard setup. What changes is where the approval lives: under the bank's own app instead of Anthropic's.